**A guard to run before deferring a tool's output**

A tool loop that answers slow calls with "still running" needs to screen them first. On the Claude API, no deferred output is possible for a server tool, an MCP connector tool or `wait` itself. The same holds when Claude's code issued the call through programmatic tool calling, or when the result carries `tool_reference` blocks, which go in one final first result once the tool has finished. Anthropic-schema client tools and tools missing from the request fail the screen as well. What remains, a custom tool that the request defines, can use async tools.